**A plan benefit worth checking before trying the Claude API**

Someone who already has a Claude plan and wants to start building with the Claude API should first look at which plan it is. Starting October 7, 2026, three of them included credits for the API on a monthly basis, which the subscriber claims. The plans named in that release were Claude Team, Claude Max, and Claude Ultra.